One public number with its source satisfies the finance portion: revenue, valuation, funding raised, or employee count. The legal portion is longer, covering the majority owner (plus any ownership record), the company's legal name and addresses, and its country, number and date of registration. The person applying adds a selfie and government ID if their identity isn't yet verified in the portal. These are inputs to Anthropic's Enterprise Frontier Safeguards application, a beta program applied for in the Verification Portal. Since most answers come from colleagues, asking ahead of time helps. Public bodies and universities can skip some items.